**Q: What information comes with each tool request Claude makes? I'd like to see a concrete one.**

In the Claude Cookbook tutorial on Programmatic Tool Calling (November 24, 2025), a Python helper visualizes each Claude API response, and every tool use block displays four things: the tool's name, a unique ID beginning with `toolu_`, the caller, and a JSON input. One block from the regular tool calling run with `claude-sonnet-4-6` looked like this:

```
Tool Use: get_custom_budget
ID: toolu_013oegKwjvToLwEW1daDD8av
Caller: model (direct)
Input:
{
  "user_id": "ENG001"
}
```

Here `get_custom_budget` is a mock tool that checks for a custom travel budget. The other five budget calls in that response each carried a different ID and a different `user_id`.